Counsel holds the formal merit opinion on an incoming cease-and-desist letter, and a triage rating is only a structured read used to route the matter. The same restraint covers the sender's legal citations, which are flagged for the user with no autonomous call that a claim is valid or invalid. Both limits are stated by the `/ip-legal:cease-desist` skill for its receive mode (`--receive`), in the ip-legal plugin of Anthropic's claude-for-legal repository.